A contributor fixes a bug in one method of the Anthropic Ruby SDK, and the reviewer asks where the rest of the fix is. Much of the logic exists more than once. GA and beta code are twins, as in `resources/messages.rb` and `resources/beta/messages.rb`. Some entry points come in fours: `create`, `stream`, `stream_raw` and `count_tokens`. The platform clients each derive their own base URL and attach per-attempt auth, and Bedrock and Vertex also rewrite the request in `adapt_request`.

A fix usually needs applying to every twin. The repository's CLAUDE.md recalls a streaming-header fix that landed in the generated `stream_raw` and missed the hand-written `stream` beside it. She checks each sibling, and where she can, she uses a shared piece such as `Helpers::Messages` or `AWSAuth`, which CLAUDE.md prefers over parallel copies.